# Troubleshooting: reading a failed call in the Anthropic C# SDK

The type of exception thrown by the Anthropic SDK for C# shows where a call to the Claude API went wrong. Each entry starts from a symptom.

**The service answered with a non-2xx status.** Expect an `AnthropicApiException`, which exposes `StatusCode` and `ResponseBody`. It is the non-2xx form of `AnthropicServiceException`, the type meaning that the service reported an error. When the body names an error type, the parsed value is in `ErrorType`, with values such as `RateLimitError`, `OverloadedError` and `InvalidRequestError`.

**A stream was working and then reported an error.** An `error` event inside an otherwise successful stream surfaces as `AnthropicSseException`.

**The transport failed.** `AnthropicIOException` wraps the underlying `HttpRequestException`. The client treats this kind of failure as retryable.

**Data didn't match the SDK's models.** `AnthropicInvalidDataException` points to undeserializable JSON, a failed `Validate()`, a missing required field, or a wire shape a helper couldn't interpret. The SDK's hand-written code throws this type more than any other.

**A `catch` for `AnthropicException` missed the error.** All the types above derive from that base, but several cases are kept outside it on purpose. Cancellation and client-side timeouts arrive as `OperationCanceledException` or `TaskCanceledException`. Invalid arguments at public entry points produce `ArgumentNullException` or `ArgumentException`. Asking a platform client for an operation it can't offer produces `NotSupportedException`.